A founder who does her own selling has not hooked up her calendar or any call recording tool to Claude, and she wonders whether meeting preparation will work without them. In the Common Room plugin it will, since both connectors are optional.

A calendar connector enables automatic meeting lookup in two skills, `call-prep` and `weekly-prep-brief`. If no calendar is connected, both skills ask her for the meeting details instead.

A conversation intelligence connector supplies Zoom or Gong transcripts, which `call-prep` uses for logging calls. Without one, the skill asks for her notes.

She can start with neither connector and type in meeting details and notes herself. The Common Room MCP server (`mcp.commonroom.io/mcp`) is different: it must be connected and authenticated.